**What do I see after typing `/commercial-legal:customize`?**

Provided setup is complete, the skill, part of the commercial-legal plugin in Anthropic's claude-for-legal repository, has Claude display a map of your practice profile, the stored settings for your contracts team. The map is grouped, with a one-line summary of each current value. There are nine groups:

1. Company / who you are
2. Risk posture
3. People
4. Playbook positions
5. NDA triage preferences
6. Review preferences
7. House style
8. Workflow
9. Integrations

Claude is then told to ask which one you want to adjust; you can pick a section or describe the change in your own words.